**Q: For symmetry, my wrapper builds the same `tool_definition` object for adding and for withdrawing a tool. Any problem with that?**

The two blocks aren't symmetric. Under the `inline-tools-2026-09-15` beta header on the Claude Messages API, a full definition by value is accepted only in `tool_addition`. A `tool_removal` block takes a reference instead. This system message withdraws a tool named `db_query`:

```json
{
  "role": "system",
  "content": [
    {
      "type": "tool_removal",
      "tool": { "type": "tool_reference", "name": "db_query" }
    }
  ]
}
```

Removal applies from that position onward and isn't permanent. Later in the same conversation, you can bring the tool back with a `tool_addition` block, either by defining it again or by re-offering it. Have the wrapper emit a reference on the removal path.